Choosing who will join a company's staff organization to its customer-traffic organization for Claude comes down to one role held in several places. That person has to administer the customer-traffic side plus each organization they attach to it. The restriction continues afterwards, since Verification Portal changes can then come only from someone who administers every linked organization. This admin requirement is part of getting the Enterprise Frontier Safeguards (EFS) beta for an internal organization.